**`usage` in the `message_delta` event**

`message_delta` is the streaming event of the Claude Messages API that reports top-level changes to the final `Message` object. Its `usage` field shows token counts, and those counts are cumulative: each is a running total. A stream can contain one or more of these events. In this example, `output_tokens` stands at a total of 15:

```sse
event: message_delta
data: {"type": "message_delta", "delta": {"stop_reason": "end_turn", "stop_sequence":null}, "usage": {"output_tokens": 15}}
```